The regulatory-legal plugin's cold-start-interview skill has Claude explain to non-lawyer users that it will pause before steps with legal consequences. The steps it lists are signing a contract, terminating someone, sending a demand, filing something, clearing a launch and responding to a regulator. At each pause, Claude is to ask whether the user has reviewed the step with an attorney and to put together a short brief so that the conversation with the attorney is fast. The skill is part of anthropics/claude-for-legal on GitHub.